An app receiving Zoom RTMS media can wait for a stop webhook or for a socket failure to learn that a stream has ended. When it wants deterministic teardown instead, with the backend initiating the shutdown, there is a dedicated request for it. The Zoom plugin's RTMS connection reference, published in Anthropic's knowledge-work-plugins repository, calls this graceful stream closure and points to `STREAM_CLOSE_REQ`, sent over the signaling socket.